Inside a `session.usage` event, Claude Managed Agents (beta) places a cumulative snapshot whose totals match those on the session object. It holds the `usage` object and, if the session has a budget (a spending cap), the `budget` too. The C# and Go SDKs name these `Usage` and `Budget`. Part of a `usage` object looks like this, with `list_cost` in cents:

```json
"usage": {
  "input_tokens": 5000,
  "output_tokens": 3200,
  "list_cost": {
    "amount": "187",
    "currency": "USD"
  },
  "active_seconds": 342.5
}
```